Keeping files across Messages API requests, or continuing after a `pause_turn`, involves returning the code execution container's id. Where that id goes in the Anthropic Go SDK depends on Agent Skills. A request that uses skills sets `ID` on `OfContainers` next to its `Skills`. A request without skills sends the plain id through the non-beta `OfString` variant.

```go
// with skills
next.Container.OfContainers.ID = anthropic.String(id)

// without skills
next.Container = anthropic.MessageCreateParamsContainerUnion{OfString: anthropic.String(id)}
```